**We have a nightly job that lists our MCP tunnels through `/v1/organizations/tunnels`. I saw it's marked deprecated. Is it broken now?**

It isn't broken yet. Existing integrations that call the Anthropic Admin API endpoint `GET /v1/organizations/tunnels` continue to work with the `anthropic-beta: mcp-tunnels-2026-05-19` header and the `org:manage_tunnels` scope. That support lasts for the migration window, and the endpoint will be removed afterward, so your job needs a planned move. The replacement is `/v1/tunnels` on the Claude API, which takes the `anthropic-beta: mcp-tunnels-2026-06-22` header and a WIF token carrying the `workspace:manage_tunnels` scope. Until you switch, keep the older header and scope on the Admin API calls.